Priya runs a nightly video-transcoding job through a Model Context Protocol (MCP) server. After her client has collected the output, she wants the finished job and its stored results removed instead of left to expire.

SEP-1686 (Tasks, created 2025-10-20), the historical record of the experimental tasks feature in the `2025-11-25` MCP specification, has a request for this. A task is a durable record of a request's execution, and the party that created it (the requestor) removes it and its results with `tasks/delete`:

```json
{
  "jsonrpc": "2.0",
  "id": 6,
  "method": "tasks/delete",
  "params": {
    "taskId": "786512e2-9e0d-44bd-8f29-789f320fe840",
    "_meta": {
      "modelcontextprotocol.io/related-task": {
        "taskId": "786512e2-9e0d-44bd-8f29-789f320fe840"
      }
    }
  }
}
```

The response's `result` holds only `_meta`, with the same `modelcontextprotocol.io/related-task` task ID. The server may reject the deletion, allow it only for certain statuses, or not support it at all. The draft specification moves tasks into the `io.modelcontextprotocol/tasks` extension (SEP-2663), and the current specification is authoritative.